The mode dropdown for a Claude Code Remote Control session, a local session operated from the web or mobile app, shows the permission mode that the local session is in. That includes a mode set from the terminal. The display updates whenever the mode changes in the app or in the terminal. Bypass permissions is the one mode it doesn't show. Sessions hosted by the desktop app or the VS Code extension report mode changes to claude.ai as they happen, the same as terminal-hosted sessions.